Before a board call, a CEO named Joon wants two round numbers: monthly burn and months of runway. The agent his team built keeps digging through month-by-month spreadsheets instead of quoting the short summary already written in its background notes.

The fix is in the prompt. An agent built with the Claude Agent SDK treats `CLAUDE.md`, its persistent memory file, as guidance, so it may prefer detailed data files such as CSVs when they exist. The Claude Cookbook tutorial "The chief of staff agent" (September 12, 2025), which uses `claude-opus-5-5`, recommends explicit instructions, such as asking for "high-level financial numbers from context". In the Python SDK, with `agent` as an open `ClaudeSDKClient`:

```python
await agent.query(
    "What's our current runway? Use high-level financial numbers from context."
)
```

That phrasing signals that Joon wants the simplified executive summary from `CLAUDE.md`.